# How to retire old SSH host programs for Claude Desktop

In an SSH remote session, Claude Desktop runs two programs on the host: a remote server and the Claude Code engine. An administrator can preinstall both on a Linux host and turn on the managed key `sshHostProgramsPreinstalled`. The preinstalled versions are kept in `/usr/libexec/claude-desktop-ssh`. Each new release goes in beside the earlier ones, so that folder collects old versions over time. Retire them in this order.

**1. Confirm that every device has updated.** Devices that haven't updated yet still need the older programs. If even one device is still behind, leave the old versions where they are.

**2. List what still runs from the folder.** Updated devices are only half of the test, because nothing may be running from the old files either. As root on the host, run:

```bash
ls -l /proc/[0-9]*/exe 2>/dev/null | grep /usr/libexec/claude-desktop-ssh/
```

Each line of output is a process whose executable lives in the folder. Compare the paths with the versions that you plan to remove.

**3. Wait if an old file appears.** A line that points to an old version means that the version is still in use. Keep it, and run the command again later.

**4. Remove the old versions.** Do this only when both conditions are true together: all devices have updated, and no process runs from the old files.

The processes that the command lists belong to one host, so repeat steps 2 through 4 on each prepared host.